**Glossary: terms used before round 1 of `/claude-api hillclimb`**

**Hill-climbing.** Improving a Claude-powered app against a fixed eval through repeated rounds of running the eval, reading failures and changing the codebase.

**Step 0.** The first of two prerequisites in the flow. It establishes that a runnable eval exists.

**Step 0.5.** The second, separate prerequisite. It proves that the eval can be climbed by ruling out a harness whose numbers mislead.

**Eval script.** A program started from the command line that exercises the app against a fixed set of prompts and prints a score. Two details about it are needed before iteration starts: the exact command, and the place where it writes per-case results.

**Per-case record.** What every eval run has to keep for each case. It has four parts: the full transcript, `model`, `usage` and the grade dict. A runner that emits nothing but an aggregate score falls short of this requirement.

**`usage`.** The token counts for a case, covering input tokens, output tokens and cache tokens.

**Same-call rule.** The requirement that a case's transcript and its score originate in one model call. Calling the model a second time just to collect a transcript breaks the rule, since the stored text and the graded text are then different samples.

**Behavioral proxy.** A behavior scored in place of the real outcome. A proxy is acceptable when measuring the real outcome in every round would be too expensive, on two conditions: it is stated up front, and the winning variant is run once on the real eval at the end.